**Q: I've written plenty of lock-based code and would rather avoid it. Did Claude's scraper review in the Cookbook memory tutorial offer a different data structure instead?**

Yes, Option 2 swaps the lists for thread-safe collections. In the Claude Cookbook memory tool tutorial (May 22, 2025), Claude Sonnet 4.6 (`claude-sonnet-4-6`) reviewed a multi-threaded Python web scraper and suggested making `self.results` and `self.failed_urls` into `Queue()` objects. Items are added with `.put()` rather than `.append()`, and `scrape_urls()` converts the queue to a list on return.

```python
from queue import Queue

# in __init__
self.results = Queue()
self.failed_urls = Queue()

# in scrape_urls(), for each completed result
if "error" in result:
    self.failed_urls.put(result["url"])
else:
    self.results.put(result)

# after the executor block
return list(self.results.queue)
```

The review ranked Option 3, collecting results in the main thread, as the best approach.